The founder of a three-person design studio has heard that her team's working methods can be packaged as files for Claude to apply. She has a free afternoon and doesn't know what to decide first.

Those packages are Agent Skills: organized folders of instructions, scripts and resources, built around a SKILL.md file, that agents load on demand. Anthropic's suggested first step for getting started is to pick the surface you build on, meaning claude.ai, the Claude API, or Claude Code, and then begin from Anthropic's resources.

The choice has a practical effect, since each surface installs a skill differently. In claude.ai the skill is uploaded as a zip. On the Claude API it is uploaded through the Skills API. In Claude Code the folder is placed in `~/.claude/skills/` (personal) or `.claude/skills/` (project). Her team works in claude.ai, so she picks that surface.